A marketing agency's developer finds that Claude has a set of plugins in several campaign channels where her automation never granted them. Manual changes are locked, and she knows that attaching an ordinary package of access to a channel by hand would have been refused.

A channel rule can produce this. In Claude Tag, a Bundle is a package of instructions, repositories, plugins, credentials, and domains, and a channel rule applies a Bundle in many channels at once. Claude Tag read-only mode doesn't cover channel rules. By setting one, a person can still give Claude a Bundle's access in a channel while the mode is on.

When auditing what Claude can use, she should review channel rules along with direct attachments. Read-only mode accompanies the Claude Tag API, which is in beta and available to Claude Enterprise organizations only.